An access report may show a Claude Enterprise custom role with just two permission rows and make it look narrow. If one of them is the row below, the role reaches every product feature not labeled beta or research preview:

```json
{
  "type": "rbac_role_permission",
  "resource": {
    "type": "organization",
    "organization_id": "12345678-1234-5678-1234-567812345678"
  },
  "action": "capability_access_all_ga"
}
```

The Admin API never spells such a grant out feature by feature, and `capability_access_all` (every product feature) is listed the same way. A correct tally credits the full set, minus model access, `permission_`-prefixed permissions and `inference_hooks_inspection`.